`permissionDecision: "defer"`, returned by a Claude Code `PreToolUse` hook in a `claude -p` run, keeps the tool from executing and leaves the pending call in the transcript. The turn ends with a result that carries `stop_reason: "tool_deferred"`, the `session_id`, and a `deferred_tool_use` field holding the tool's `id`, `name`, and `input`:

```json
{
  "type": "result",
  "subtype": "success",
  "stop_reason": "tool_deferred",
  "session_id": "abc123",
  "deferred_tool_use": {
    "id": "toolu_01abc",
    "name": "AskUserQuestion",
    "input": { "questions": [{ "question": "Which framework?", "header": "Framework", "options": [{"label": "React", "description": "Component library"}, {"label": "Vue", "description": "Progressive framework"}], "multiSelect": false }] }
  }
}
```